Role-based access control (RBAC) with deny-by-default is the permission model for Foundation, the minimum viable security tier in Anthropic's guide "Zero Trust for AI agents". Roles are defined to match agent functions, each role is assigned the minimum permissions it requires, and all access not explicitly granted is blocked. The guide says to treat this as "a starting posture, not a destination." Its example is an email-drafting agent, which needs email permissions and not access to the finance department file share.